**Claude Desktop is installed on the same laptop as my MCP App server, so I can skip making the server public and test against localhost, right?**

Not for this workflow. Claude on the web (claude.ai) and Claude Desktop both support MCP Apps, which are MCP servers whose tools come with an interactive UI. For local development with them, though, you need to expose your server to the internet. The server can keep running on your machine, and a tool like `cloudflared` tunnels traffic through to it. You then add the tunnel's public URL, with `/mcp` appended, to Claude as a custom connector.

If you want to test against `http://localhost:3001/mcp` directly, the basic-host test host in the `modelcontextprotocol/ext-apps` repository accepts that address through its `SERVERS` environment variable.